**Q: I ran `curl -I` against the MCP server URL that Claude Code won't connect to and got a 405. So the server is broken, right?**

No, a `405` shows that the server is up. Many MCP endpoints answer only POST requests, so the reply still confirms that your machine can reach the URL. Read the results like this:

- `404` or `405`: the server is up and reachable.
- `401` or `403`: the server is up and you need to authenticate.
- No response: check the URL and your network.

For a `401` or `403`, use the browser sign-in by running `/mcp`, selecting the server and choosing `Authenticate`. Servers that take a token instead, such as GitHub's, get it on the add command:

```bash
claude mcp add --transport http <name> <url> --header "Authorization: Bearer <token>"
```